A company links its Claude Console organization to a Claude Team plan, spends the month's pooled API credits, and keeps sending Claude API requests. The additional usage is billed in the usual way. That outcome applies when the organization is invoiced through Anthropic sales, and it holds equally for credits that come from a Max or Ultra plan. The included credits cover the first part of usage, and normal billing covers whatever goes past them.